Reassembling conversations from log events has occupied a developer at a ski-resort operator for a week. The events arrive from staff using Cowork and Claude Code, and the goal is a readable record of what was asked and answered.

Those feeds, Cowork's OpenTelemetry logging and Claude Code monitoring, are the OpenTelemetry-based alternatives available for those two products. They push data to a collector that the organization runs. For retrieving session content, Anthropic recommends the Compliance API.

Its session endpoints, available only to Claude Enterprise organizations, return each transcript as a sequence of prompts, responses, tool calls, and tool results. With a Compliance Access Key carrying `read:compliance_user_data`, the developer pulls from `/v1/compliance/apps/sessions/local` for sessions on users' machines and `/v1/compliance/apps/sessions/remote` for Cowork sessions in the cloud.